**A conversation about an internal transfer on Claude Platform**

*Noor, an organization admin, is moving to a product team and will become an organization developer. Two colleagues talk through the effects on workspaces, the units that separate a Claude Platform organization's projects and teams.*

**Sam:** Noor sees every workspace today. Does that continue?

**Ines:** No. Blanket access belongs to the organization admin and billing roles. Promotion to either one grants it, and demotion to user or developer takes it away. She keeps only the workspaces where someone manually assigned her a role.

**Sam:** So her new team's workspace needs an explicit step.

**Ines:** Yes. Organization users and developers have to be added to each workspace by hand. We pick from Workspace Admin, Workspace Developer, Workspace Limited Developer and Workspace User. Workspace Billing can't be handed out.

**Sam:** Later we'll take her out of the old search workspace, where she has an assigned role and uses a personal API key.

**Ines:** That key stops working in the search workspace shortly after the removal. Leaving the organization is a different event: her personal keys would be archived, and if we re-invited her she would have to create new ones, since archived keys aren't restored.

**Sam:** She also appears in a workspace named Claude Code. Who made that?

**Ines:** Anthropic did, automatically, the first time one of our members signed in to Claude Code with a Claude Console account. It keeps Claude Code's API keys, usage and rate limits apart from our other workloads. Each key there is bound to the member who created it, so removing Noor from it would end her Claude Code key. She still uses the tool, so leave her in.